A platform engineer at a logistics company has a research agent working on her laptop and wants many colleagues to use it at once, without one person's conversation sharing a container with another's. She also wants the running agent unable to call out to arbitrary websites.

Tier 3 of the Claude Agent SDK hosting cookbook, found at `claude_agent_sdk/hosting/kubernetes` in the anthropics/claude-cookbooks repository, is built for this. It runs the agent on a Kubernetes cluster and gives every session, meaning one ongoing conversation, its own isolated pod. Network-level controls ensure that agent pods can only reach the Anthropic API. A FastAPI gateway creates and deletes the pods, Redis records which session lives in which pod, and an egress proxy combined with a NetworkPolicy confines outbound traffic to the path toward `api.anthropic.com`.